Two teammates at a media company run the same mod test and get different results. It passes for Noah, who has an older Claude Code, and fails for Ingrid, who updated recently. The test checks that `acme-guard`, their policy mod (a mod listed in `prependPlugins` that can refuse another before it loads), stops an inline mod named `runner`, and it looks for the word "refused" in the error.

The error's wording under `claude plugin test` depends on the version. Claude Code v2.1.326 or later says "hooks module left out", as in `runner: hooks module left out by acme-guard`. Earlier versions say "refused".

One regular expression accepts both. Here `message` holds the `error.message` caught from the test's first call on `$`, which is where the mods load and the refusal is thrown:

```typescript
expect(message).toMatch(/^runner: (hooks module left out|refused) by acme-guard/)
```